**Removing a member from a workspace with the Claude API**

To take a member out of a workspace using the Claude API's beta organization endpoints, send a DELETE request to the path for that member. Fill in `{workspace_id}` with the workspace's ID and `{user_id}` with the user's ID:

```
DELETE /v1/organizations/workspaces/{workspace_id}/members/{user_id}
```

GET and POST requests on this same path get and update the member instead. The DELETE form is the endpoint known as Delete Workspace Member.